The `worktree.sparsePaths` setting in Claude Code's `.claude/settings.json` lists the directories to check out when Claude creates a git worktree:

```json
{
  "worktree": {
    "sparsePaths": [
      ".claude",
      "packages/api",
      "packages/shared"
    ]
  }
}
```

With this file, a new worktree gets `.claude/`, `packages/api/`, and `packages/shared/`, along with root-level files, instead of the full tree. If `.claude/settings.json` already holds other keys, such as `permissions.deny` rules, add the `worktree` key alongside them and do not replace the file.